**I'm about to write to Anthropic because our Azure subscription won't link in the Verification Portal. I was going to say "linking is broken, please help" and leave it there. What should actually go in it?**

Include three things when you ask your Anthropic account team or Anthropic support about a linked cloud account:

1. Your organization's name.
2. The account's ID, which in your case is the Azure subscription ID.
3. The exact message that you got.

Copy the message word for word, since similar messages call for different steps. For example, “This subscription couldn’t be linked” and “Claude usage in this subscription is already linked somewhere else” are separate cases. The same three items apply to an AWS account or a Google Cloud project.